Where a Claude Enterprise spend limit gets configured depends on whom it covers. Broad defaults, whether for a seat tier, a group, or the organization, live in claude.ai settings. A limit aimed at one individual member, called a per-user override, can be written programmatically with an Enterprise Admin API key that holds `write:spend_limits`. That write goes to the Spend Limits API endpoint `POST /v1/organizations/spend_limits`, which takes only `scope.type: "user"`. The API is offered to Claude Enterprise organizations alone, so Claude Console organizations cannot call it.